Halfway through a data-cleaning task, Oskar's script can't reach a vendor's download site. He messages his admin, who adds the domain to the allowlist, the list of permitted domains, within minutes. Oskar retries in the same conversation and hits the same block, three times over.

The admin made no mistake. Claude Cowork applies network settings when a new session is created. Changing the network access mode or adding domains to the allowlist during an active conversation doesn't take effect in that session, however often the step is retried.

Oskar's fix is to start a new conversation, which picks up the updated settings. On Team and Enterprise plans these settings live in **Organization settings > Capabilities** under **Code execution**, and admins who change them can save members some confusion by telling them to begin a fresh Cowork conversation afterward.